**How to connect the Speko plugin and narrate a first paragraph**

Speko is a voice AI platform with a plugin in the Claude marketplace. Connecting it gives Claude the ability to narrate text, transcribe audio and place phone calls. These steps follow Speko's listing and end with a narrated audio file.

**1. Open the listing.** Find Speko in the Claude marketplace and choose "Add to Claude."

**2. Sign in.** The plugin uses OAuth, a sign-in method in which you authorize access to an account. You do this once. Google or GitHub sign-up works inside the same flow, and there are no API keys to paste.

**3. Send the starter prompt.** The listing suggests beginning with narration:

> Narrate this paragraph in a calm voice.

Paste the script you want read aloud along with the request.

**4. Choose a voice.** Speko's listing offers 100+ voices to pick from.

**5. Collect the result.** The narration comes back as an audio file. A longer version of the prompt, also from the listing, asks for it directly: "Narrate this paragraph in a calm voice and send me the audio file."

**6. Know where the access tools are.** Two tools in the plugin's list sit under the `agent_access` prefix:

```
agent_access.overview
agent_access.oauth_grant.revoke
```

Going by their names, the first gives an overview of access and the second revokes an OAuth grant.

With narration working, the other two headline tasks, phone calls and transcription, also begin from a plain request in the conversation.